Fast mode is not available on Claude Platform on AWS. In the area of limits, that platform matches the Claude API in one respect and differs in two. The Claude API's documented rate limits, which cap how many requests an organization can make over a defined period, apply to it. Billing and limit management work differently there.